**What kind of portfolio system do the "report-only" rules in the Claude for Financial Advisors plugin apply to?**

They apply to a portfolio system whose tools can identify households and accounts, look up a current value and run reports, but which return no structured holdings. The rules sit in the file `partials/rules/report-only-systems.md`, under the heading "Portfolio systems that run reports", in Anthropic's GitHub repository `anthropics/claude-for-financial-advisors`. That plugin gives financial advisors ready-to-run workflows for Claude Cowork, written as plain instructions in Markdown and JSON, which draw live data through third-party connectors. Anthropic describes the repository as a reference implementation that is not actively maintained or monitored.